**My agent's MCP entry uses `agent_token_header`. Does a plain gateway check exercise that path?**

It doesn't. On a self-hosted Claude Managed Agents server, `agent_token_header` sends the signed token that names the agent in an `Agent-Identity-Token` header. `cma-server check-gateway`, which sends an MCP gateway valid and invalid tokens, tests a single header per run and defaults to `Authorization`. Add `-agent-token-header`:

```bash
./cma-server check-gateway -config check-gateway.yaml -agent agent_011CYm1BLqPXpQRk5khsSXrs \
  -url https://mcp-gateway.example.com/tickets -agent-token-header
```

Here `check-gateway.yaml` is a separate settings file that holds copies of the server's `mcp` and `agent_identity` sections, and `-agent` names an agent that the gateway allows. The command never sends a vault credential. Against a receiver that requires one to list tools, every run fails, so test that receiver in a session.